Two rules shape the answer to a Claude Messages API tool call that returns `tool_reference` blocks. The call takes a single final result, sent once the tool has finished, and that result carries those blocks alone. Breaking the second rule with extra content produces `cannot be mixed with other content`. Breaking the first, by putting even a lone `tool_reference` block in a running or late async result, produces the 400 error ``a `tool_result` that holds a `tool_reference` block``.